**Q: We don't show Claude's thinking to users. Can I leave those tokens out of my latency math?**

Keep them in. For the latency of a Claude API task, thinking tokens are output tokens whether they are displayed or not, so hiding them does not take them out of the count. In the approximate equation for task time (calls × time to first token + output tokens ÷ output speed + everything else), thinking belongs in the "output tokens" term.

Output speed treats thinking the same way. That measure, abbreviated OTPS and given in tokens per second, describes how fast the response arrives between its first token and its last, and it includes thinking.